Calling the Admin API endpoints for members and invites takes different permissions than reading analytics does. In a Claude Enterprise organization, an Enterprise Admin API key needs other scopes besides `read:analytics` for those endpoints. What `read:analytics` does allow is use of the Usage and Cost Analytics API and the Claude Enterprise Analytics API. An Enterprise Admin API key created in claude.ai with that scope is called an Analytics API key.